**Is scaling alone really enough to undo Claude's image preprocessing?**

*My converter assumes the picture gets centered with borders on both sides, so it shifts before it scales. Applied to Claude's boxes, everything drifts.*

Remove the shift. Claude pads images only along the bottom and right edges, so the origin `(0, 0)` stays at the top-left corner of your content. Mapping a returned coordinate back to the original image takes one linear rescale on each axis:

```python
original_x = x / resized_w * original_w
original_y = y / resized_h * original_h
```

Here `resized_w` and `resized_h` are the dimensions Claude resized your upload to before padding, which depend on the model's resolution tier. Use those values as the divisors, not the padded dimensions.